**New to dev containers here. Does my container need anything in it before the Claude Code feature will work?**

It needs Node.js and npm. The `claude-code` Dev Container Feature, which installs the Claude Code CLI and comes from the anthropics/devcontainer-features repository, requires both to be available in the container. You can satisfy that in one of three ways. The first is to start from a base container image that includes Node.js. The second is to add the Node.js feature to your `devcontainer.json`. The third is to let the Claude Code feature attempt to install Node.js automatically, which is a best-effort step that works on Debian/Ubuntu, Alpine, Fedora, RHEL and CentOS.